To retrieve one SMS campaign in Zoom Phone, an app uses the OAuth scope `phone:read:sms_campaign:admin` or `phone:read:sms_campaign:master`, which belong to the endpoint "Get an SMS campaign". To list campaigns instead, the scope is `phone:read:list_sms_campaigns:admin` or `phone:read:list_sms_campaigns:master`, tied to the endpoint "List SMS campaigns". This pairing is recorded in `granular-scopes.md`, the OAuth scope reference shipped with the Zoom plugin for Claude in the anthropics/knowledge-work-plugins repository.